An online tutoring product covers free trial lessons itself, while a school pays for lessons in its classes. Each teacher already has a user profile, so which ID goes on a request?

Under Linked billing (beta, Claude API), which bills requests to a customer's Claude organization, the answer depends on who pays. School-paid requests send the ID of the linked profile that represents the school's organization. Requests that the product pays for can keep the teacher's own profile ID.

This Python SDK call to Claude Opus 5.6 is a trial lesson, where `uprof_01HV9Z` is the teacher's profile. With `billing_policy` left out, the product pays and the `user-profiles-billing-2026-10-01` beta header is optional.

```python
client = anthropic.Anthropic()

message = client.messages.create(
    model="claude-opus-5-6",
    max_tokens=1024,
    messages=[{"role": "user", "content": "Hello, Claude"}],
    user_profile_id="uprof_01HV9Z",
)
```